**Q: My Claude recap says a big share of my month went to one topic. If I export my data, will it tell me which conversations fed into that recap?**

It won't. A Claude data export contains your saved monthly recaps, but it doesn't include the list of chats that a recap used, so there's no such list to check the recap against. Claude generates the summary and topic breakdown from your chats and from your sessions and tasks in the cloud, and the proportions or narrative can occasionally be inaccurate. If a percentage looks wrong, use the thumbs feedback on the Reflect page to report it. Each account's recap covers only that account, which matters if you use more than one.